For security work, five partner names appeared among the new Claude Marketplace listings that Anthropic announced on November 4, 2026: Chainguard, Checkmarx, Cyera, Rubrik, and Tanium. Security was one of the areas that grew in that expansion, alongside developer infrastructure, creative, and productivity. The Marketplace is the catalog of partner agents and products that teams use to get more from Claude.